Of the material involved in a schema-constrained request to Claude, what is kept? The prompt and Claude's reply are not stored. Only the JSON schema that accompanied the request goes into a cache, where it stays no longer than 24 hours after it was last used. There are also restrictions for Covered Models. These terms describe the qualified eligibility for zero data retention (ZDR) of structured outputs, the Claude Platform feature that makes a response follow a developer's JSON schema.